Your code never has to execute a server tool call that a Claude API response left unfinished, because the API runs it as the following request begins. This holds if the turn stopped with `pause_turn` and you re-sent the assistant content, and equally if it stopped with `tool_use` in a mixed server and client turn and you sent client `tool_result` blocks. The pending call in question appears as a `server_tool_use` block with no matching result block.